A mobile-game publisher sends key-rotation reminders to whichever team owns the workspace of each Claude API key. The Python reminder script lists keys through the Admin API, and after its upgrade to API version `2026-10-21` it could no longer tell which workspace any key belonged to.

Since that version, API keys no longer return `workspace_id`. The ID of a key's workspace is in `scope.workspace_id`, and it is filled for keys in the default workspace too. A key scoped to the organization has no `scope.workspace_id`, so the script must allow for its absence:

```python
workspace = key.get("scope", {}).get("workspace_id")
if workspace is None:
    notify_platform_team(key)        # organization-scoped key
else:
    notify_workspace_owner(workspace, key)
```

A missing value should not be read as "default workspace", because default-workspace keys carry their workspace's ID like any other workspace key.